**Message threads on the Claude API: what they remove from the wait**

Time to first token (TTFT) is the delay before the first piece of a response arrives. In a long conversation with the Claude API, two separate costs contribute to it. Every call uploads the whole conversation, which the API handles again before the model starts, and the prompt prefix also has to be processed. Prompt caching addresses the second cost, since a cache read skips reprocessing the prefix. A message thread, set with the `thread` request field, addresses the first.

With a thread, each call after a conversation's first sends only its new messages. TTFT as the client sees it therefore drops on those later calls. The thread itself caches nothing, and the model still reads the entire conversation. Threads and prompt caching are complements for that reason, and a thread's gain is measured on top of caching, never as a replacement for it.

The workload that benefits makes many calls over one history that only grows by appending. The gaps between those calls, counting tool execution time and the user's pauses, must be shorter than a thread lasts. There also has to be something heavy to leave out of the request: a long accumulated prompt, large payloads, or a slow uplink that makes every upload expensive.

Several workloads get nothing from it. A task that finishes in one call has no later call to shorten. A wait measured on a task's first call is unchanged, because the saving begins with the second call. Code that rebuilds the conversation history has no append-only record for a thread to continue. On short prompts the difference is typically too small to tell.